A developer choosing how to add subagents to a Claude Agent SDK application has three options: write them in code, store them as markdown files under `.claude/agents/`, or depend on the built-in `general-purpose` subagent. Subagents are separate agent instances that take on focused subtasks for the main agent. The recommendation for SDK applications is the first option, programmatic definition, which means passing definitions through the `agents` parameter of `query()`, as in this TypeScript example:

```typescript
import { query } from "@anthropic-ai/claude-agent-sdk";

for await (const message of query({
  prompt: "Review the authentication module for security issues",
  options: {
    agents: {
      "code-reviewer": {
        description: "Expert code review specialist.",
        prompt: "You are a code review specialist."
      }
    }
  }
})) {
  if ("result" in message) console.log(message.result);
}
```